**Q: I've heard JetBrains added an outside AI coding agent to its IDEs. Which one came first, and do I have to install anything?**

The first was Claude Agent. According to Anthropic's customer case study on JetBrains, the company integrated Claude Agent as its first third-party coding agent available directly inside the IDE. It requires no additional plugins or subscriptions. JetBrains is the company behind IntelliJ IDEA, PyCharm and other IDEs, and the case study says more than 15 million developers worldwide use them. Claude Agent is built on Anthropic's Claude Agent SDK, the technology that also powers Claude Code. It joined Junie, the first-party coding agent that JetBrains launched in April 2025.